The `international-expansion` skill in Anthropic's employment-legal plugin (claude-for-legal repository) has Claude raise an explicit permanent establishment (PE) risk flag for certain roles: sales, business development, account management, or anyone authorized to negotiate or sign contracts on the company's behalf. The flag warns that such a role may create a taxable permanent establishment in the country even before a legal entity exists. The skill calls this a tax question, not an employment question, and says tax counsel must assess it before the first hire.